**I've synced our skills repository into our organization, and now I want Claude Tag to be able to open pull requests against it. How do I give it write access?**

Add the repository to a bundle, which is a grouping of things such as repositories and plugins that Claude has access to. The Claude GitHub App must already be linked to your GitHub organization before you start.

Go to `claude.ai/admin-settings/claude-tag` and open a bundle on the **Bundles** tab under **Claude's access**. In the bundle's **What's in it** section, select **Add**, then **Repository**, and pick your skills repository. It then appears in the **What's in it** table as a row with the type **Repository**.